Before any data is gathered, two practical matters get decided alongside how complex the question is. Which tables, metrics, dimensions and time ranges will the answer require? And should the result arrive as a number, table, chart, narrative or some combination of them? Anthropic's Data Analyst plugin labels these "Data requirements" and "Output format" and assigns them to Claude in the opening step of its `/analyze` skill, titled "Understand the Question."